**Mailtrap MCP server: sandbox project and inbox tools**

The Mailtrap MCP (Model Context Protocol) server in the Claude marketplace has tools for projects and inboxes in the sandbox, Mailtrap's email testing environment. Three tools deal with sandbox projects:

```
list-sandbox-projects
create-sandbox-project
delete-sandbox-project
```

Five deal with sandbox inboxes:

```
create-sandbox-inbox
get-sandbox-inbox
update-sandbox-inbox
delete-sandbox-inbox
clean-sandbox-inbox
```